**An install command appears under the spinner**

While Claude is responding in Claude Code, a message offering a `/plugin install` command may show up beneath the spinner, and the same plugin may sit first in the Discover tab of `/plugin`. Nothing has been installed at that point; Claude Code leaves installation to the user. These two displays mean that the plugin is not yet installed and that the session matched a pattern defined for it in a marketplace, which in the terminal must be allowlisted in managed settings. The patterns responsible are the plugin's relevance signals.